**Question:** I created an organization webhook with the Anthropic Go SDK and tried to store the result in a `*anthropic.BetaOrganizationWebhookEndpoint` variable. The types don't match. Isn't that what creation returns?

**Answer:** Creation has its own return type. The beta method `client.Beta.Organization.Webhooks.New` sends POST /v1/organizations/webhooks and returns `*anthropic.BetaNewOrganizationWebhookEndpoint`, with "New" in the type name.

```go
client.Beta.Organization.Webhooks.New(ctx context.Context, params anthropic.BetaOrganizationWebhookNewParams) (*anthropic.BetaNewOrganizationWebhookEndpoint, error)
```

The type you declared, `*anthropic.BetaOrganizationWebhookEndpoint`, is what `client.Beta.Organization.Webhooks.Get` and `client.Beta.Organization.Webhooks.Update` return. Declare your variable as `*anthropic.BetaNewOrganizationWebhookEndpoint`, or let `:=` infer it. `New` takes only a context and an `anthropic.BetaOrganizationWebhookNewParams` value, with no endpoint ID argument.